**Do I have to plan a whole folder structure before my Agent Skill works?**

No. One `SKILL.md` file is a basic Skill: YAML frontmatter with `name` and `description`, followed by Markdown instructions. Add files later as it grows, and mention their paths in `SKILL.md`. Claude loads those bundled files only when it needs them.

```markdown
---
name: pdf-processing
description: Extracts text and tables from PDF files, fills forms, and merges documents. Use when working with PDF files or when the user mentions PDFs, forms, or document extraction.
---

## Overview
For advanced features, JavaScript libraries, and detailed examples, see ./reference.md. If you need to fill out a PDF form, read ./forms.md and follow its instructions.
```